Copying a skill into a commerce agent is only one part of adding a flow. The tools called by that skill have to be wired in as well, and the new flow gets its first eval cases. For a shopping or merchant agent that exists already, one command in the Claude Code plugin of the open-source Claude for commerce blueprint covers the skill, the tool wiring, and those initial cases: `/add-commerce-flow`.